**For our TypeScript dashboard I want to count Claude timeouts, network failures, and billing errors separately. What do I check for each?**

Go from narrow to broad, using these properties of `Anthropic` in the Claude TypeScript SDK:

1. `APIConnectionTimeoutError` is a client timeout, meaning the SDK stopped waiting.
2. `APIConnectionError` is any connection failure before a response arrives. It includes client timeouts, so it belongs after the first check.
3. `APIError` takes in both of those, plus error responses and error events in a stream.

A billing error is a 402, which has no class of its own. Catch `APIError` and compare its `status` with 402. One failure escapes all three buckets: a connection that drops in mid-stream isn't caught by `APIError`, so streaming code has to handle it separately.